`sandbox/openshell-skills/` is the directory from which the openshell-policy project's sandbox image copies in the policy advisor guide of NVIDIA OpenShell 0.1.2. The project, in the anthropics/claude-quickstarts repository, does this as a workaround because the guide never reached the workload under the docker driver. While the guide was absent, agents that had been told to read it found `policy.local` but would not guess its API, and as a result they filed no policy proposals.